An Elixir developer is adding Claude-written product blurbs to a vending-kiosk backend and builds each HTTP request himself. His company subscribes through Google Cloud Marketplace. He has drafted headers for an API key and a workspace, and cannot find a key to put in the first.

No such key exists: Claude Models on Google Cloud (Anthropic managed) has no API keys. A raw HTTP request authenticates with a Google access token:

```
Authorization: Bearer <Google access token>
```

Both drafted headers come out. The request sends neither `x-api-key` nor `anthropic-workspace-id`, because the workspace ID is already part of the URL. He should copy that URL from the platform's docs page, since it differs from the Claude API's. Request bodies, responses and the `anthropic-version` header match the Claude API, and model IDs such as `claude-sonnet-5-6` carry no prefix.